**Q: Once I've answered the `/matter-intake` questions, which files get written, and where do they end up?**

Everything goes under `~/.claude/plugins/config/claude-for-legal/litigation-legal/matters/`. The `/matter-intake` skill in Anthropic's litigation-legal plugin first generates a slug from the matter name, using lowercase letters, hyphens and the year. It then creates `[slug]/matter.md`, which holds the full narrative intake, and `[slug]/history.md`, which is seeded with the intake as its first entry. A structured row for the matter is appended to `_log.yaml` in the `matters/` directory. The skill also tells Claude to confirm that row with you, in these words: "Here's the row I'll write — any edits?"